**Turning off a single browser action takes a single key**

To withhold just one action from Claude's browser use tool, name that member and leave out the others, which keep their defaults:

```json
{
  "type": "browser_toolset_20260801",
  "configs": {
    "hold_key": { "enabled": false }
  }
}
```

With this entry, `hold_key` is no longer offered. The remaining default members are still enabled, the optional four (`javascript_exec`, `file_upload`, `read_console`, `read_network`) remain off, and `defer_loading` stays `false` everywhere. The object that makes these per-member overrides possible is `configs`, and its values accept the fields `enabled` and `defer_loading`.